`allowed_hosts` answers "for which hosts?" and `injection_location` answers "in which parts of the request?" for an `environment_variable` vault credential in Claude Managed Agents (beta). The first is an array inside `networking`, and the second is independent of it. The sandbox holds an opaque placeholder in place of the secret, and a placeholder in a disabled location is left as it is, neither substituted nor stripped. If that literal string reaches a third party, either the host was missing from `allowed_hosts` or the location was turned off for the credential.